**Fields of a spend limit increase request object**

A `BetaSpendLimitIncreaseRequest` is the object listed in `data` by the Claude API's beta organization endpoint `GET /v1/organizations/spend_limit_increase_requests`. In the example response it has ten fields: `id`, `actor`, `created_at`, `period`, `resolution`, `resolved_at`, `resolved_by`, `spend_summary`, `status` and `type`. The excerpt below omits the nested `actor`, `resolved_by` and `spend_summary` objects.

```json
{
  "id": "id",
  "created_at": "2019-12-27T18:11:19.117Z",
  "period": "daily",
  "resolution": {
    "type": "decision"
  },
  "resolved_at": "2019-12-27T18:11:19.117Z",
  "status": "approved",
  "type": "spend_limit_increase_request"
}
```